**Q: Writing middleware that adds headers for Claude Platform on AWS. Which routes get `anthropic-workspace-id`, and which can skip it?**

Add it to every inference request and every resource request. That group includes calls to the Messages API, the Models API, the Files API and the Claude Managed Agents endpoints. The header's value tells Claude Platform on AWS which workspace the request targets, and it is required on those routes.

Admin API requests are the exception, since they don't require the header. Listing models or uploading a file needs a workspace ID just as sending a message does.

If you use the platform-specific SDK client, which is in beta (`AnthropicAWS` in Python), the client handles the header for you, so the middleware matters mainly for hand-built HTTP requests.